When a request to Claude includes several documents, an application has to trace each cited passage back to the right one. The citations feature of the Claude API handles this with a number counted from 0 across all the documents in the original request, so a value of 1 means the second document. That number is the citation's document index.